# Change request: add file checks (beta) to an existing Inference hooks setup

**Scope.** A Claude Enterprise organization already sends prompts and tool calls to its AI security server, which returns allow or deny verdicts. **Mode** is **Block the request**. This change adds uploaded files.

**Prerequisite.** The server must have rules for file frames, the requests that describe uploads, and must still answer prompts. The protocol tells a server to allow frame types that it doesn't recognize, so an outdated server normally lets every file through, whichever **Failure handling** option is selected.

**Steps.**
1. Record the present **Mode**, then select **Shadow mode** for the trial.
2. Turn on **Check files** and confirm.
3. Adjust **Largest file size (MB)** or **File verdict timeout (ms)** if needed, and click **Save changes**.
4. When the server's records look right, return **Mode** to **Block the request**.

**Risk.** Shadow mode covers every kind of check. From step 1 to step 4, denied prompts and tool calls also proceed.

**Verification.** After enforcement resumes, wait about a minute. In a claude.ai chat, upload one file that the rules deny, watch for the refusal, and find the deny in the server's records. Plain text and code files make poor samples, since they might get no file check. If the upload succeeds, examine **Recent errors**, the rules, **Enforce verdicts**, **Mode**, **Requests inspected (%)**, and **Who is inspected**.

**Full stop.** Turning **Enforce verdicts** off halts all checks, prompts included, and preserves the configuration. Switching it either way needs about a minute to reach every Anthropic server, and requests in flight finish under the earlier setting. Turning it back on opens a confirmation dialog box that restates the failure handling choice.